A veterinary clinic's reminder service exports every agent job to a spreadsheet each night. The developer's script requests the list a fixed fifty times and hopes that this covers everything.

Claude Managed Agents (beta) gives a definite stopping signal. Each job is a session, and `GET /v1/sessions` returns sessions in pages instead of all at once. The `limit` query parameter controls the page size. Every response carries a `next_page` cursor, which goes into the `page` parameter of the following request. When `next_page` is `null` (`None` in Python), no results remain. In the Python SDK, the fixed count becomes a loop on the cursor:

```python
page = client.beta.sessions.list(limit=10, agent_id=agent.id)
while True:
    for listed_session in page.data:
        print(listed_session.id)
    if page.next_page is None:
        break
    page = client.beta.sessions.list(
        limit=10, agent_id=agent.id, page=page.next_page
    )
```